After an MCP (Model Context Protocol) server answers a tool call with a task handle (a `CreateTaskResult`), the client learns how the work is going by asking repeatedly. As long as the work is still running, each answer is a regular task response like this one:

```json
{
  "resultType": "complete",
  "taskId": "786512e2-9e0d-44bd-8f29-789f320fe840",
  "status": "working",
  "createdAt": "2025-11-25T10:30:00Z",
  "lastUpdatedAt": "2025-11-25T10:50:00Z",
  "ttlMs": 3600000,
  "pollIntervalMs": 5000
}
```

In SEP-2663 (Tasks Extension, created 2026-04-27, Final; the current specification is authoritative), the JSON-RPC method used for this polling is `tasks/get`, with the task ID in `params.taskId`.